**Q: I believe the synchronous Zoom Scribe call lets you set diarization and a profanity filter in its config, not just the batch one. Is that right?**

Yes. For the synchronous request `POST /aiservices/scribe/transcribe` in Zoom AI Services Scribe, both `diarization` and `profanity_filter` are among the common `config` fields. The Scribe API reference in the partner-built Zoom plugin for Claude lists seven common fields in total: `language`, `word_time_offsets`, `channel_separation`, `timestamps`, `output_format`, `profanity_filter` and `diarization`. The `config` object itself is one of the two required top-level fields of that request, alongside `file`.